The crew job is one of five jobs in `review.yml`, the GitHub Actions workflow of the pull request review crew in anthropics/claude-quickstarts. It runs on each ready pull request that comes from a branch of the same repository. The job holds the model key and a read-only token, and it executes the pull request's code only inside the sandbox. Three kinds of pull request are skipped: Dependabot's, those from forks, and the crew's own stacked pull requests, which go from a branch `review-crew/pr-N` into another branch.